**Q: Our production day starts when first shift clocks in, not at midnight. I figure that's normal and that it matters a lot for the Claude for Manufacturing setup. Correct?**

Correct on both counts. The plugin's onboarding reference `time-config.md` says the production day often begins at the start of first shift instead of at midnight. It also calls this the single most consequential answer among the four shift and day questions that Claude asks each site, because the start of the production day decides which day every number belongs to. Claude asks for it in Part 2 of the time interview, alongside the shift pattern, midnight-crossing shifts and planned production time.